To keep invented detail out of law school clinic documents, gaps in a draft are left as visible placeholders, and only what the case facts support gets written into the practice-area template. Legal assertions get similar treatment. Each one is "a hypothesis the student verifies, not a conclusion the draft guarantees," and it must be marked that way. These two rules make up the drafting step that Claude follows under `/legal-clinic:draft` in Anthropic's claude-for-legal repository.